A volunteer secretary for a neighborhood association has four recorded planning sessions for the summer fair. The committee wants one list showing who promised to do what, what was agreed and what is still unsettled.

The Wispr Flow integration for Claude covers this under summarizing and extracting. Its Claude marketplace listing says Claude can pull three things from recordings: action items, decisions and open questions. It can do so from any single recording or from a series of meetings, which matters here because the secretary's material is spread over four sessions.

With the sessions captured in Wispr Flow and the account connected to Claude, he asks for the action items, decisions and open questions across the fair planning meetings. Those three categories match the committee's request: the promises, the agreements and the unsettled points.